**`distinct_user_count` in Get Plugin Usage**

`distinct_user_count` is a number on each row of the Claude API's beta Get Plugin Usage response (`GET /v1/organizations/analytics/plugins`). It counts distinct users with recorded install or invocation activity for the plugin on the requested day. A user who only installed the plugin and never invoked it is included. In date-range mode, which `starting_date` turns on, the value is recomputed as an exact distinct count over the whole window and is never a sum of per-day values.